**Whose apps does a shared Claude artifact use?**

If a colleague sends you a Claude artifact that reads from Asana, you connect your own Asana to use it. Each user brings their own app connections, whether the artifact was shared or published. Results come from someone else's connection in only one mode, where what you see is drawn from the connection of the editor who shared the artifact. That mode is called live sharing. App connections for artifacts work on web and desktop for people on Pro, Max, Ultra, Team, or Enterprise plans.